**Q: I assumed Claude's structured outputs accept any valid JSON Schema. Are there actual rules, and what do they deal with?**

There are rules, and not every JSON Schema feature is accepted. Structured outputs on Claude Platform make Claude's response follow a JSON schema sent in `output_config.format`. The structured outputs schema rules span four areas: the supported JSON Schema features, property order, complexity limits, and schema compilation.

Feature support is the area that most directly corrects your assumption, because a schema containing an unsupported feature returns a 400 error. When you send a raw schema, remove those features, set `additionalProperties` to `false` on every object, and strip keywords outside JSON Schema, such as OpenAPI's `nullable`. Consult the same rules for questions about ordering, complexity or compilation.